**Adding context to chunks before embedding them**

One way to make a RAG (Retrieval Augmented Generation) system for Claude retrieve more accurately is to attach relevant context to each document chunk before its embedding, or vector representation, is computed. The order matters, because the context has to be present when the chunk is embedded in order to improve the quality of the result. Anthropic calls this technique Contextual Embeddings and described it as part of Contextual Retrieval in a Claude Cookbook guide titled "Enhancing RAG with contextual retrieval" on September 13, 2024.